**Stage change for an MCP extension**

A stage change, as SEP-3392 (created 2026-09-25) defines it for Model Context Protocol (MCP) extensions, is a move from one stage directory to another, such as `specification/beta/` to `specification/stable/`, or to `specification/archived/`. An Extension Maintainer opens a pull request that makes the move and links the SEP that the change requires, if there is one. A Core Maintainer approves it, and no other change to an extension repository needs Core Maintainer approval. GitHub does not redirect a moved path, so the Extension Maintainers update the links that break.